To give an agent subagents, set up dynamic workflows or configure an advisor in Claude Managed Agents, a developer edits the agent's persisted configuration. All three settings belong in a single place on the agent object, which takes an object value. An agent that uses none of them can omit it. The field in question is `multiagent`.